Update Bundle Repositories is the beta Claude API endpoint that replaces the GitHub repositories a Claude Tag Bundle grants Claude write access or read-only access to. If two requests update the same Bundle, the later one wins. Because `repositories` and `read_only_repositories` are each sent as a whole list, a list in the later request replaces what the earlier request set for that list.